The conflicts gate in the privilege-log-review skill, part of Anthropic's claude-for-legal litigation-legal plugin, is described as unbypassable. Before reviewing a privilege log, Claude is to look for the matter slug, the matter's identifier, in this file:

```
~/.claude/plugins/config/claude-for-legal/litigation-legal/matters/_log.yaml
```

If the matter is missing, Claude is told to refuse the review and route the user to `/litigation-legal:matter-intake`, which runs the conflicts check and sets up the matter workspace.